On Anthropic's side, trusting an Azure managed identity means recording who issues its tokens, which account the workload maps to, and which token claims qualify. Those are the federation issuer, the service account and the federation rule, and all three are needed. They can be defined by sending their values to the Admin API. The Claude Console can also build them for you from identical values: go to the Workload identity page (`platform.claude.com/keys/workload-identity`), click **Connect workload**, and pick the **Microsoft Entra** tile.